Seat types in Claude depend on the organization's plan. The Team plan offers Premium and Standard seats, and the seat-based Enterprise plan offers the same two. The usage-based Enterprise plan comes in two forms: the one with two seat types has Chat and Chat + Claude Code, and the one with a single seat type has only the seat called Enterprise.